# Incident review: two failures after swapping Claude Sonnet 5.5 for Claude Sonnet 5.6

**Summary.** A travel-software team moved two workloads from Claude Sonnet 5.5 to Claude Sonnet 5.6 by changing the model and nothing else. A desktop-testing agent on Amazon Bedrock failed at once, and a separate nightly batch job lost part of its results.

**Failure 1: the testing agent.** The agent used computer use through `computer_20251124`. Claude Sonnet 5.5 and Claude Haiku 5.5 accept that version on Amazon Bedrock. Claude Sonnet 5.6 supports computer use only through the `computer_toolset_20260801` toolset, and any earlier version gets a 400 error.

The first repair swapped in the toolset and deleted the old tool's beta header. Requests still failed with a 400, because they also carried `fine-grained-tool-streaming-2025-05-14`, a beta header that can't be combined with the toolset. The team removed it and put `eager_input_streaming: true` on the one user-defined tool that needed it. A third change reworked the request and agent loop, since the toolset lets Claude Sonnet 5.6 send several actions in a single turn and the loop had expected one.

**Failure 2: the batch job.** Its requests asked for long itineraries, with `max_tokens` above 128,000 and the `output-300k-2026-03-24` beta header. That header has no effect on the output limit of Claude Sonnet 5.6. Creating the batch succeeded, so no alert fired, but every oversized request came back as `errored`. The job now caps `max_tokens` at 128,000 and divides longer output among several requests.

**Also found.** A planning service used the beta advisor tool with Claude Opus 4.8 as the advisor. Claude Sonnet 5.6 returns a 400 error for it, and likewise for Claude Sonnet 5.5. It accepts versions 5.2, 5.1 and 5 of Claude Mythos and Claude Fable, Claude Opus 5.6, 5.5 and 5, and itself. The team chose Claude Opus 5.6.